A full account of everything that happened on an employee's laptop is not something a Claude Enterprise transcript can give. The record is built from requests arriving at the Claude API, so unsent local files and other activity that stays off the API leave no trace, and file or network actions are visible only as tool calls and their results. Nothing is installed on the device and nothing extra is collected. This is the design of local session capture in the Compliance API.